Switching off Anthropic Human Review, the examination of automated safety findings by approved Anthropic reviewers, disables more than the review itself. One Claude Platform feature stops functioning in such a workspace outright. Since workspaces on Enterprise Frontier Safeguards always have the review off, they fall under the same limit. The feature in question is App Attest.